An IT administrator keeps an inventory of every add-on enabled in the company's Claude workspace, with a line for each tool it exposes. The marketing team has asked for a market-research connector, and he needs the exact tool names for his record.

For the Euromonitor Passport connector, which brings Euromonitor International's market intelligence into Claude, the marketplace listing shows two tools:

```
passport_ai_suggested_questions
passport_ai_summary
```

Both names begin with `passport_ai_`. The listing gives the names without separate descriptions, so his entry can record the two identifiers along with the connector's stated purpose: answering market questions in natural language from Passport data and analysis, with citations. He can also note that use requires an active Passport subscription, and that enabling it takes workspace administrator approval where company policy requires that.